The web editor at a patient advocacy group is asked by her board why they should build their own assistant when anyone can open a general chatbot. The Epilepsy Foundation's experience with Sage, its Claude-powered epilepsy assistant, offers one answer. David-Alexandre Jost, the Foundation's Chief Technology and Innovations Officer, told Anthropic in a customer Q&A that the Foundation decided early on to have authoritative content from the start. His reason was that scared people looking for a cure or treatment end up on forums and sites no one has checked. Nothing is published on epilepsy.com until both the editorial board and the marketing team approve it. Jost said that this review is exactly why Sage could be grounded in that knowledge base, and that the grounding is the difference between Sage and opening any AI chatbot and prompting it.